Noor, a financial analyst, has added a segment revenue pattern to her agents' instruction file and needs to publish the edit. Act 4 of the research-desk workshop for Claude Managed Agents (Anthropic's cwc-workshops repository) publishes a new version of the Skill, the versioned instructions that agents load on demand, with a multipart POST:

```bash
# The upload folder name must match the `name` in SKILL.md (edgartools-sec-data).
curl -sS -X POST "https://api.anthropic.com/v1/skills/$(jq -r .skill_id desk.json)/versions" \
  -H "x-api-key: $ANTHROPIC_API_KEY" \
  -H "anthropic-version: 2023-06-01" \
  -H "anthropic-beta: skills-2025-10-02" \
  -F "files[]=@skills/edgartools/SKILL.md;filename=edgartools-sec-data/SKILL.md"
```

The skill id comes from `desk.json`. The detail to watch is the folder name. The file sits locally in `skills/edgartools/`, but the upload folder name must match the `name` in SKILL.md, so the `filename` part uses `edgartools-sec-data`.